Staff at a museum complain that their virtual-tour kiosk works all day and then crashes when they close it at night. The contractor who maintains it knows the app runs on the Zoom Video SDK for Windows.

For "Application crashes on exit", the troubleshooting guide in the partner-built Zoom plugin (anthropics/knowledge-work-plugins) blames an incorrect cleanup order. The correct sequence has four steps: leave the session if still in one, wait for the `onSessionLeave` callback while processing messages, clean up the SDK, and destroy the SDK object last.

```cpp
void Cleanup() {
    // 1. Leave session first
    if (sdk->isInSession()) {
        sdk->leaveSession(false);
    }
    
    // 2. Wait for onSessionLeave callback
    // (process messages while waiting)
    
    // 3. Cleanup SDK
    sdk->cleanup();
    
    // 4. Destroy SDK object
    DestroyZoomVideoSDKObj();
}
```

Step 2 is only a comment here, so the contractor must write the waiting code before `sdk->cleanup()` is called.